Survey researchers at a polling company keep asking Claude to chart the response files they attach, and Claude can't fetch the Python libraries it wants. Their administrator, Ngozi, wants installs to work.

In Chat in Claude Desktop on third-party (3P), that code runs in the advanced file analysis sandbox, an isolated local VM whose commands reach the hosts in `allowedEgressHosts`. Package managers contact their default index, so Ngozi lists that index's hosts. For pip, there are two:

```
pypi.org
files.pythonhosted.org
```

A single entry can also open the sites of common package managers. The devices need Claude Desktop 2.42304.0 or later.

Listing a host has consequences. Sandbox commands run without an approval prompt by default, and a command can upload anything the sandbox can read to a listed host and run what it downloads from there.